**A colleague's Claude Fable 5.2 agent rarely hands work off, while mine does it constantly. Same model, so why?**

Delegation isn't a fixed rate. How much Claude Fable 5.2 passes to subagents, the helper agents that take on parts of a task, depends on your harness and your tasks. The harness is the product code and prompts around the model. In an agentic coding product whose prompts invite delegation, Claude Fable 5.2 delegates readily. Compare what your prompts and your colleague's say about handing work off, and compare the tasks too. The difference matters for spend, because subagents can account for a large part of what a session costs.